**Surely the reasoning right before Claude's final reply sticks around, since it's the freshest? I'm on Claude Haiku 4.5 with tools.**

Recency doesn't save it. By default, Claude Haiku 4.5 keeps thinking blocks only while their turn is in progress, and the removal takes every earlier block in one step. Consider this history:

```text
User:      What's the weather in Paris?
Assistant: [thinking 1] [tool_use]
User:      [tool_result, cache breakpoint]
Assistant: [thinking 2] [text]
User:      [text, cache breakpoint]
```

The last user message is text, not a tool result, so both blocks go: `[thinking 1]`, which came before the tool call, and `[thinking 2]`, which came before the reply. The same holds for Claude Sonnet 4.5, Claude Opus 4.1, Claude Opus 4 and Claude Sonnet 4 on platforms that still serve them.